The Tahoe Lead Removal Project took a collaborative approach to AT&T over the lead cables in Lake Tahoe and avoided confrontation. Its mission statement read: "We don't blame AT&T, and they are not a villain in this situation. In reviewing the old Bell Labs Technical Journals, we developed a deep respect for the incredible technological innovation these cables represented at the time." Anthropic's case study says the team presented removal as completing a technological transition that began decades ago.